**Q: With two installs alive at once, I keep losing track of which name goes in which command. What's the rule during a Claude Enterprise MCP tunnel certificate option change?**

Match the name and directory to the install that you're acting on. The second install, which uses the new certificate option, gets another install name, and that name goes in each step and command for it. Its work happens in a new directory, which keeps the first install's files from being overwritten. When you remove the first install, whether early or at the end, switch back to the first install's own name and directory. Added Docker Compose hosts follow the same pattern, because each one is moved with its own name and directory.